Pinning a seed, re-drawing a train/test split, randomising A/B, adding a `status` field and normalising values before they are compared are all minor edits to an eval for a Claude application. A reviewer who finds a problem that one of these edits would solve has little reason to stop at describing it. The practice in an eval audit is to offer to fix and not just flag: when the remedy for a finding is small, the auditor makes the change.